# Three ways Claude observes a desktop

The computer use tool in the Claude API is declared as `computer_toolset_20260801`, a toolset of 17 member tools that your application executes on a desktop you control. Most members change something on screen. Three of them only look.

`screenshot` takes an empty input, `{}`, and your application answers with an image of the whole display. `cursor_position` also takes `{}`, but the answer is text giving the pointer's `[x, y]` location. `zoom` takes `region: [x0, y0, x1, y1]`, where the first pair is the top-left corner and the second pair is the bottom-right corner, and the answer is an image of that rectangle alone.

Zoom exists because a downscaled full screenshot can make fine detail illegible. Your application captures the rectangle at full resolution, then scales the capture to fit inside your usual screenshot dimensions without changing its aspect ratio. Line numbers, tab titles, button labels, status-bar text and sidebar file names become readable this way.

A model running the toolset, such as Claude Opus 5.5, zooms when asked about small text or particular elements that it can't read at the screenshot's default resolution. When an expected zoom doesn't happen, narrow the question from the whole screen to one region or element, for example the title of the second tab.

All three members share one frame of reference: the pixels of the full-display screenshots you return, counted from the top left. That frame governs `region`, `coordinate`, `start_coordinate` and the `cursor_position` report. A zoom does not replace it, so a click that follows a zoom is never relative to the zoomed image. Applications that shrink screenshots before sending them must scale Claude's coordinates back up before acting on the real display.